In the MongoDB Atlas fraud-review recipe from the Claude Cookbook, the Claude Managed Agent has a single route to the database: it calls a custom tool, and the host application queries MongoDB with `pymongo` and sends the answer back. The setting chosen for this design is `"networking": {"type": "limited"}` in the config of a cloud environment. In Python, that config goes to the beta method `client.beta.environments.create`, here with the name `fraud-review-env`:

```python
config = {"type": "cloud", "networking": {"type": "limited"}}
environment = client.beta.environments.create(name="fraud-review-env", config=config)
```